Who approves, where requests route, and which customer is meant: a pushed authorization request (PAR) in the Claude Platform OAuth beta answers each with one parameter. Approval by an administrator on behalf of an entire organization is expressed as `connection_type=organization_shared`. Routing the connection's requests to whoever owns the OAuth app is `connection_auth_target=platform`. The customer is represented by a non-archived user profile in the developer's own organization, whose ID is passed as `user_profile_id`.